**Q: Path check done. What goes back to Claude on reject, and which path do I hand my writer on accept?**

On reject, answer that `tool_use` block with a `tool_result` flagged `"is_error": True` and a short explanation. On accept, swap the resolved path in for the raw string that the model supplied, so the write lands at the location you checked. In a Python file-writing loop on the Claude API:

```python
ROOT = Path.cwd().resolve()

for block in tool_uses:
    args = block.input  # already validated
    target = (ROOT / args["path"]).resolve()
    if not target.is_relative_to(ROOT):
        tool_results.append({"type": "tool_result", "tool_use_id": block.id, "is_error": True,
                             "content": "path escapes the project root"})
        continue
    tool_results.append({"type": "tool_result", "tool_use_id": block.id,
                         "content": run_tool(block.name, {**args, "path": str(target)})})
```

`run_tool` stands for your own function that executes the tool.